**When only one side has the add-on**

Rafael maintains an invoicing server on the Model Context Protocol (MCP) that uses an optional add-on. Clients without it get replies they can't interpret, and his workaround is a note asking users to switch clients.

MCP revision `2026-07-28` assigns this duty to the party that has the extension, meaning an optional feature beyond the core protocol, advertised in the `extensions` field of capabilities. If one party supports an extension and the other does not, the supporting party MUST either revert to core protocol behavior or reject the request with an appropriate error. The rule binds a client just as it binds a server.

Rafael checks whether the client's capabilities list the extension identifier. When it is missing, he answers with core behavior or returns an error. Extensions SHOULD document their expected fallback behavior, so he consults the extension's description when choosing.